**Q: We want a quiet pilot. Will launching Claude Tag message everybody in Slack, and would we pay for those messages?**

By default it does message everyone, and you don't pay for it. The Launch step of setup for Claude Tag (Claude working in your team's Slack) has a toggle called `Let members know they can now tag Claude`, unless you paired a whole Slack Enterprise Grid. When it's on, Claude Tag sends each member a DM saying it's available. Those messages do not count toward billing. The toggle is on by default, so for a quiet pilot, turn it off before pressing `Launch Claude Tag`, and keep it off until your pilot channel is running well and you want wider adoption.